# Decision Guide: Labeling a Required Message Order

In the Claude Security plugin for Claude Code, the Early Reachability Audit checks whether code handles a message too soon. A path is early against the protocol state boundary when the protocol permits a message type only after a transition (version agreed, keys exchanged, channel opened, session bound) and the implementation processes it earlier. Deciding this requires knowing the required order, and the audit has Claude record where that order came from.

1. **The protocol has a written definition, and a copy sits inside the target.** An ordering checked against that copy is labeled spec-verified.
2. **A written definition exists, but the target holds no copy.** An ordering quoted from knowledge is labeled spec-recalled. Fetching the documentation is not an option: the stage tells Claude never to reach out to the internet for any reason, and nothing outside the target is read.
3. **No written definition exists, but the code declares its intent.** An ordering taken from state enums, assertions, comments or the handling of the symmetric peer is labeled code-reconstructed.
4. **Neither exists.** The message type is unconstrained.

Recalled and reconstructed requirements are weaker evidence, and the record has to say so.

When input is processed before the transition supposed to gate it, the result is a state-ordering gap. It counts as a finding, one of the cases where early reachability is wrong, alongside unintended-early items and boundary bookkeeping defects such as state shared across connections before identity. An attacker being able to drive the transition cheaply makes the gap more reachable, not less of a gap. A defect fitting none of these shapes gets its own description. Individual vulnerabilities met during this work are a byproduct, since the stage is not a bug hunt.